`Job 12 has finished.` is an example of a short final result in async tools on the Claude Messages API. It fits the case where a running result, one with `status: "running"`, already carried the call's last output. The call still has to be ended:

```json
{
  "type": "tool_result",
  "tool_use_id": "toolu_01",
  "content": "Job 12 has finished."
}
```

A final result doesn't need a `status`. The API would also accept a `completed` result with no `content`, but Claude might then call the `wait` tool for more output.